**Worked example: catching a conflict during commercial-legal setup**

Suppose a lawyer runs `/commercial-legal:cold-start-interview`, the setup skill of the commercial-legal plugin in anthropics/claude-for-legal. The scripted opening has already set expectations: roughly ten minutes, a focus on this team's playbook, escalation rules and deal breakers over generic best practices, and a later request for a handful of recently approved agreements that show positions in practice.

**Getting the escalation matrix.** This document probably exists already, like a playbook, style guide or jurisdiction list. Following the skill, Claude asks "Paste a link or a doc, or give me the short version" and does not ask the lawyer to reconstruct it from memory. The skill treats forced re-typing as failing an interviewer's first job. The lawyer pastes the matrix.

**A stated fact disagrees.** The lawyer later gives a threshold that differs from the pasted one. The skill calls for a sanity check, where one is possible, on any rule citation, statute number, case name, deadline, threshold, jurisdiction or registration number before it enters the configuration. A conflict with pasted material, or with Claude's own understanding, is raised in this form:

```
You said the threshold is X; my understanding is Y — can you confirm which goes in the profile? [premise flagged — verify]
```

The skill's reason is that a wrong fact written into CLAUDE.md, the practice profile file, propagates into every future output.

**Before writing.** The lawyer had left the "one thing" (the team's deal-breaker) unanswered. Claude is required to list such open items, watching especially for the playbook positions, the "one thing" and the seed agreements, and to ask whether to fill them now or leave placeholders. It waits for the decision, because the skill allows no silent gaps: a placeholder should be the user's deliberate choice.